**What Claude's Microsoft 365 connector is allowed to read**

The Microsoft 365 connector lets Claude search Outlook, Teams, OneDrive and SharePoint for a person with a work or school account in a Microsoft Entra tenant. Its permissions are delegated, which means Claude acts as that one person and mirrors the access they already hold. Anything a member can't see directly in Microsoft 365 stays out of reach through Claude too. Claude accesses Microsoft 365 only when the user asks, or when a scheduled task that the user set up needs it.

The read permissions are grouped by the data they cover.

**Outlook.** The mail set includes MailboxFolder.Read for folder structure, MailboxItem.Read for items in the mailbox, and MailboxSettings.Read for settings such as the user's timezone. Mail.Read.Shared extends search to shared mailboxes where the user is a delegate, with full access or with folder-level delegation. That needs only standard admin consent and the delegate permissions already configured in Microsoft 365.

**Calendar.** Calendars.Read covers calendar events, and Calendars.Read.Shared covers calendars shared with the user.

**Teams.** Chats use Chat.Read, Chat.ReadBasic, ChatMember.Read and ChatMessage.Read. Channels use Team.ReadBasic.All, Channel.ReadBasic.All and ChannelMessage.Read.All.

**Directory.** User.ReadBasic.All reads basic profile information for all users in the organization. People.Read finds people, for example to start a chat with them.

**Files.** Files.Read reads the user's files, Files.Read.All reads every file the user can access, and Sites.Read.All reads items in SharePoint sites. SharePoint search spans the entire tenant under the user's permissions, and an admin can't restrict it to specific sites.